# How to authenticate a Python workload on AWS to the Claude API with an STS token

Workload Identity Federation lets an AWS workload reach the Claude API by exchanging an identity token that AWS signs. On the STS path, which works on Lambda, EC2, ECS and EKS, that token comes from the AWS STS operation `GetWebIdentityToken`. These steps assume that outbound web identity federation is enabled for the AWS account, that the workload's IAM role is allowed `sts:GetWebIdentityToken`, and that a federation rule already exists in the Claude Console.

**1. Write a function that fetches the token.** Request the audience `https://api.anthropic.com`. Give the boto3 client an explicit region, because only regional STS endpoints offer this operation. If the client says the operation doesn't exist, check the region and confirm that your AWS SDK version includes the API.

**2. Hand the function to `WorkloadIdentityCredentials`.** Pass the function object without calling it. The Anthropic Python SDK goes back to STS through it on each refresh.

**3. Send requests** with `client.messages.create(...)`.

```python
import os

import anthropic
import boto3
from anthropic import WorkloadIdentityCredentials


def get_sts_web_identity_token() -> str:
    sts = boto3.client("sts", region_name="us-east-1")
    resp = sts.get_web_identity_token(
        Audience=["https://api.anthropic.com"],
        SigningAlgorithm="RS256",
        DurationSeconds=300,
    )
    return resp["WebIdentityToken"]


client = anthropic.Anthropic(
    credentials=WorkloadIdentityCredentials(
        identity_token_provider=get_sts_web_identity_token,
        federation_rule_id=os.environ["ANTHROPIC_FEDERATION_RULE_ID"],
        organization_id=os.environ["ANTHROPIC_ORGANIZATION_ID"],
        service_account_id=os.environ["ANTHROPIC_SERVICE_ACCOUNT_ID"],
        workspace_id=os.environ.get("ANTHROPIC_WORKSPACE_ID"),
    ),
)

message = client.messages.create(
    model="claude-opus-5-6",
    max_tokens=1024,
    messages=[{"role": "user", "content": "Hello from AWS"}],
)
print(next(block.text for block in message.content if block.type == "text"))
```

In the provider, `Audience` is a list, the signing algorithm is `RS256`, the requested duration is 300 seconds, and the token sits under the response key `WebIdentityToken`. The rule, organization and service account IDs are read with `os.environ[...]`, while the workspace ID is read with `os.environ.get(...)`.